**Getting an overview of a project in Cowork Memory**

"Catch me up on this project" and "give me an overview" are requests for orientation in a project or codebase. So are "understand the codebase" and "explore this project". The Cowork Memory plugin, which keeps memory across Cowork sessions, assigns these to a skill that carries out the exploration with memory guiding it. In the plugin's list of skills it appears as `smart-explore`.